A company might reach Claude in several ways at once and want failed or slow requests to be debuggable on all of them. One API can be traced on the Claude API, Microsoft Foundry, Claude Platform on AWS, Amazon Bedrock, Amazon Bedrock (bedrock-runtime), Claude Models on Google Cloud (Anthropic managed) and Claude Models on Google Cloud (Google managed). The API with OpenTelemetry tracing across all seven of these platforms, on all models, is the Messages API.